**True or false? Four beliefs about Claude Models on Google Cloud (Anthropic managed)**

Claude Models on Google Cloud (Anthropic managed) gives each Google Cloud project its own Anthropic organization, which holds one or more workspaces. Test each statement before reading the answer.

**1. "A fresh organization is empty until someone creates a workspace."**
False. Setup creates the organization with exactly one workspace, called the Default Workspace. It's the only workspace that can't be renamed or archived.

**2. "Putting two teams in two workspaces keeps each team out of the other's resources."**
False. IAM roles are granted on the Google Cloud project, so a role covers all the workspaces in that project. Separate access takes a separate project for each team. Because every project has its own Anthropic organization, the account setup is repeated in each one, beginning at step 2, where the services are enabled.

**3. "A file belongs to the workspace whose ID was set for the request."**
True. The same rule covers skills, batches, Claude Managed Agents sessions, and other workspace resources. Each workspace has a distinct ID with the prefix `wrkspc_`, such as `wrkspc_01AbCdEf23GhIj`.

**4. "If the `ant` CLI command succeeds, the request went through Google Cloud."**
False. An `ant` version that doesn't support Claude Models on Google Cloud (Anthropic managed) ignores the `ANTHROPIC_GOOGLE_CLOUD_*` environment variables. It may fail with an authentication error, but if another credential is configured, it sends the request to the Claude API with that credential instead. Install or update `ant` to the latest version before using it in place of an SDK.